Fatima, a network administrator, hosts her company's Claude apps gateway on a server that has exactly one way out: a forward proxy that relays all outbound traffic. She wants the proxy to receive destination names and the gateway to stop looking those names up itself.

Claude Code 2.1.277 (September 18, 2026) added a variable for that layout, `CLAUDE_GATEWAY_PROXY_IS_EGRESS_BOUNDARY`. With it set to `1`, every outbound request passes the hostname to the proxy and skips resolving it locally:

```bash
export CLAUDE_GATEWAY_PROXY_IS_EGRESS_BOUNDARY=1
```

Egress here means the path by which traffic leaves the gateway's network. The variable was introduced for Claude apps gateways whose only egress is a forward proxy, so Fatima should confirm that this describes her server before she sets it.